One service, one refresh per customer at a time: that is the rule for renewing OAuth tokens in Claude Platform Linked billing (beta). When the service runs as several replicas, they share a lock. A replica takes it before reading a customer's stored tokens and releases it only once the new tokens are stored. Order matters too: the new refresh token gets written to storage first, and only then is the new access token put to use. These steps ensure that a spent refresh token never goes out late.